**`--transform` with `--raw-output` in the `ant` CLI**

In `ant`, the command-line tool for the Claude API, `--transform` selects part of a response with a GJSON path, and `--raw-output` prints a string result without JSON quotes. Paired, they extract one field as a bare string that a shell variable can hold directly.

```bash
AGENT_ID=$(ant beta:agents create \
  --name "My Agent" \
  --model '{id: claude-opus-5-6}' \
  --transform id --raw-output)
```

Here `--transform id` picks the ID of the newly created agent, a resource in beta, and `AGENT_ID` receives it unquoted.